# AWS KMS actions used by CMEK on Claude Platform on AWS, indexed by name

Setting up a customer-managed encryption key (CMEK) on Claude Platform on AWS involves two users of KMS: you, and the service principal `aws-external-anthropic.amazonaws.com`, which gets access through the key policy. Statement names below come from Anthropic's sample policy.

- **`kms:*`** goes to `arn:aws:iam::<AWS_ACCOUNT_ID>:root` in `AccountRootAdmin`. Throughout the policy, `<AWS_ACCOUNT_ID>` means the account hosting your organization.
- **`kms:CreateKey`, `kms:PutKeyPolicy`** are abilities you need in that account before starting. CMEK must also be turned on for the organization, and you must have the Claude Console Admin role.
- **`kms:Encrypt`, `kms:Decrypt`** are needed on the key by the IAM principal you sign in with, in order to attach it. The service principal also receives them, through `AllowClaudePlatformOnAWSCrypto`.
- **`kms:GenerateDataKey`** is the third action in `AllowClaudePlatformOnAWSCrypto`. It isn't among the permissions your signed-in principal needs.
- **`kms:DescribeKey`** is needed on the key by your signed-in principal to attach it. The service principal gets it in a separate statement, `AllowClaudePlatformOnAWSDescribe`.
- **`kms:ListKeys`** is optional. Together with `kms:DescribeKey`, it lets you pick the key from a list.

The two service principal statements differ in their conditions. The crypto statement carries both of these:

```json
"Condition": {
  "StringEquals": {
    "kms:EncryptionContext:anthropic:compartment_uuid": ["<COMPARTMENT_UUID>"]
  },
  "ArnLike": {
    "aws:SourceArn": "arn:aws:aws-external-anthropic:*:<AWS_ACCOUNT_ID>:workspace/*"
  }
}
```

`<COMPARTMENT_UUID>` stands for a workspace's compartment ID, and the array can hold several. The describe statement has only the `ArnLike` entry on `aws:SourceArn`.